**Receiving new security findings in real time**

To have your own systems hear about a vulnerability as Claude reports it, you want events pushed to you. Claude Security, which Claude Enterprise accounts can use in beta to scan their repositories, calls each reported vulnerability a finding and can send an event for new ones in real time. The mechanism for this push is a webhook, and the place to create one is Claude Security settings.